**Am I right that a Windows app can let the Zoom Video SDK display a user's video and still pull raw frames from it at the same time?**

You are. The Windows Video SDK guide in the partner-built Zoom plugin (Anthropic's knowledge-work-plugins repository) calls this the hybrid approach. The Canvas API, which has the SDK render to a window, handles display, while the Raw Data Pipe delivers frames to a separate delegate for processing:

```cpp
// Use Canvas for display
user->GetVideoCanvas()->subscribeWithView(displayHwnd, aspect, resolution);

// Use Raw Data for processing (different delegate)
user->GetVideoPipe()->subscribe(ZoomVideoSDKResolution_360P, processingDelegate);
```

The guide advises a lower resolution for the processing subscription to reduce CPU load. Its example uses `ZoomVideoSDKResolution_360P`, which is 640x360.